To trace why a given customer of a Claude Platform vendor can use zero data retention (ZDR) on a Covered Model after applying to Anthropic, work backwards. The customer is allowed to use it because Anthropic approved that customer. The model is included because the Platform Zero Data Retention terms cover it and extend ZDR to it. ZDR is there to be extended because the vendor has a Legacy ZDR arrangement.